When someone should no longer be able to reach a private Claude project or anything in it, a project member who holds "Can edit" permissions can cut off their access. On Team and Enterprise plans, this is done from the project's "Share" menu: clicking the role beside the person's name brings up the option called "Remove access."